**Is Claude only good for making documents, or can it actually crunch my data too?**

Claude can do both. With code execution and file creation, the feature that lets Claude run code inside a conversation, it handles advanced data analysis and data science work. It can write Python scripts to analyze data, produce data visualizations as image files such as PNG, process CSV, TSV and other data files that you upload, and build machine learning models. The feature is available to all Claude users on Free, Pro, Max, Ultra, Team and Enterprise plans, on the web, Claude Desktop and Claude Mobile. Uploads and downloads are limited to 30MB per file.